A sheet-music retailer's developer keeps a small parser that splits Claude API model names into parts for a usage report. It expects eight digits at the end, handles `claude-haiku-4-5-20251001` well, and crashes on `claude-sonnet-4-6`.

The parser needs two patterns, because Claude API model IDs come in two formats and the Claude 4.6 generation is where they divide. Models before that generation include a snapshot date:

```text
claude-{name}-{major}-{minor}-{YYYYMMDD}
```

Models from the 4.6 generation onward have no date:

```text
claude-{name}-{major}[-{minor}]
```

The square brackets mark the minor segment as optional, since major-version releases such as `claude-opus-5` omit it. A missing date alone does not prove that a name is 4.6 or later: the Claude 4.5 models also have short aliases on the Claude API, such as `claude-haiku-4-5`, which the parser should treat separately.